**How to write custom compaction instructions for the Claude API (Python)**

Compaction is a Claude API context edit, `compact_20260112`, that replaces older conversation with a summary once the context crosses a token trigger. The prompt behind that summary can be changed with the `instructions` parameter.

**1. Know what the default does.** The built-in prompt tells the model that it has written a partial transcript and asks for a summary that provides continuity in a future context, where the raw history may be inaccessible. It asks for anything helpful, including state, next steps and learnings, and it requires the result to be wrapped in a `<summary></summary>` block.

**2. Plan to write the whole prompt.** Text passed in `instructions` is not appended to the default. It takes the default's place entirely, so the complete framing of the summary becomes your responsibility.

**3. Name the details at risk.** List what the agent cannot afford to lose. A coding agent might use: "Focus on preserving code snippets, variable names, and technical decisions."

**4. Add the edit.** This configuration suits a research agent that compares model organisms and fires at 150,000 input tokens:

```python
context_management={
    "edits": [{
        "type": "compact_20260112",
        "trigger": {"type": "input_tokens", "value": 150_000},
        "instructions": (
            "Summarize this research agent transcript. Preserve every "
            "quantitative lifespan figure and effect size with its "
            "source organism, and note which documents have been read "
            "and which remain. Wrap the summary in <summary></summary>."
        ),
    }]
}
```

The example states the task, lists the figures to keep, asks for progress tracking and repeats the request for summary tags, because none of the default wording applies once `instructions` is set.